Version 1.39.0 of the Anthropic Go SDK, released on 2026-05-04, added three authentication features to the client: Workload Identity Federation, interactive OAuth and auth profiles. It also added a default HTTP client with a timeout and support for setting headers via the environment. One day later, on 2026-05-05, version 1.40.0 allowed targeting a workspace for OIDC (OpenID Connect) federation token exchange.